Deletion of a Claude Tag domain entry hands the decision about its hosts to three things: the remaining entries, the credentials, and the environment, which is the sandbox Claude works in. A domain entry is a Bundle rule that allows or blocks Claude's requests, managed with the Claude Tag API (beta, Claude Enterprise organizations only). Look at what the environment permits first. It might allow requests the entry had been stopping, so removing either an allow or a block entry can widen Claude's access.